**Setting `gateway.replicaCount` per cluster for a shared MCP tunnel**

`gateway.replicaCount` in the Helm chart for Claude Enterprise MCP tunnels defaults to 2, and you choose it separately for each cluster. Each pod counts as one tunnel client, and all installs of a tunnel together may have at most three tunnel clients, including any Docker Compose hosts at one apiece. Pick the counts when you add a cluster. If an existing cluster's count has to change, apply the change in that cluster as well.